**A yes to bookkeeping is not a yes to payment**

"An owner who says yes to bookkeeping has not said yes to money leaving." That reasoning is why Claude is instructed to ask a small business owner two questions, one about staging coded bills and one about paying them, and never to merge them into a single approval. An owner's request to just handle it does not remove the payment question; Claude gives one explanation of why it remains and still asks it. The rule comes from the ap-processor skill in Anthropic's Small Business plugin, which ranks merging the approvals as the worst mistake it could make.